`availableModels` is the allowlist that filters the models Claude Code discovers from a gateway. Discovery itself is turned on with `CLAUDE_CODE_ENABLE_GATEWAY_MODEL_DISCOVERY=1`, which populates the `/model` picker from the `/v1/models` endpoint of the Anthropic-compatible gateway named in `ANTHROPIC_BASE_URL`. Deliver the allowlist through MDM or a managed settings file. Server-managed settings can take precedence, so if you use them, check where the list applies and then set it there as well.